**Receive mode, step 4, of the ip-legal cease-desist skill**

Step 4 of receive mode in the cease-desist skill of Anthropic's ip-legal plugin tells Claude to present 4-5 options with tradeoffs for answering an incoming cease-and-desist letter, then recommend one with two sentences of specific rationale. The skill lists six:

- A: comply quickly
- B: negotiate
- C: respond firmly (reject)
- D: ignore (and preserve)
- E: pre-empt with a declaratory judgment action or cancellation
- F: file to cancel the sender's mark at the TTAB or invalidate their copyright registration